**Acceptance tests for a Compliance API session sync job**

The job under test copies Claude Enterprise session data into a warehouse. Local sessions run on users' machines or in Claude add-ins; remote sessions run in the cloud.

**Test 1: local metadata.** Given a desktop Claude Code session, the job stores the owner (`user.id` and email address), organization, workspace, `product_surface`, `created_at`, and `updated_at` from the list or retrieve endpoint. It must not fail on a missing `status`, because local sessions carry none.

**Test 2: scheduled Cowork run.** Given a Cowork scheduled task that runs in the cloud, the job finds a remote session whose owner equals the task's owner. It saves `scheduled_task_id`, which points to the task that started the session, plus the status, organization, timestamps, and `product_surface` that the remote list endpoint returns.

**Test 3: beta labeling.** Rows for Cowork, Claude Code, and Claude for Microsoft 365 are labeled stable. Rows for Claude Tag, Claude in Chrome, Claude Science, the new projects experience, and the add-ins for Google Docs, Google Sheets, and Google Slides are labeled beta.

**Test 4: skills.** A remote session that used a skill yields a transcript containing the skill content. For a local session, the test expects that content only when the client sent it as message content, and it does not expect any marker, since the content is indistinguishable from other user text. A count of words typed by users must account for this.

**Test 5: telemetry join.** Given OpenTelemetry (OTEL) events from Cowork or Claude Code in the same warehouse, a query matches them to Compliance API records on the organization and user identifiers that both share.